**Claude's size and timeout limits for MCP servers**

Claude's size and timeout limits bound two things about an MCP server used as a connector: how large a tool result is and how long a tool call takes. Developers should keep both within bounds. The limits aren't uniform. The hosted surfaces claude.ai and Claude Desktop allow about 150,000 characters per result and 240 seconds per tool call. Claude Code allows 25,000 tokens per result, configurable with `MAX_MCP_OUTPUT_TOKENS`, and its timeout is configurable with `MCP_TOOL_TIMEOUT`.